An English teacher has a task built around a short passage. She needs a script for herself and simpler directions for students, and she asks how one task can read differently on her plan than on the worksheets.

Anthropic's k12-lesson-differentiation skill allows a faceted value in the `shared` block of `differentiation.json`, the file all four documents are made from:

```
{teacher: …, student: …, stimulus?: [blocks]}
```

The order depends on the audience. A student page renders the `student` facet and then any `stimulus` blocks, so her students see their directions followed by the passage. A teacher page renders any `stimulus` blocks first, then the teacher facet as plain script, and then the student facet as one "Students see" line. Her plan shows the passage, her script, and what the class is reading.